Only one person at a used-bicycle marketplace handles safety reviews, and she is about to take three weeks off. A colleague has proposed a 14-day lifetime for review files in the company's bucket, assuming that unfinished items would wait for her return.

They wouldn't wait. In Enterprise Frontier Safeguards (beta), customer-owned storage on Amazon S3 keeps data in a bucket in your own cloud account, and `ReviewExpiryDays` (`review_expiry_days` in Terraform) sets the number of days after which Safety Case files and the team's responses expire. A file expires on schedule even if its review isn't complete. At 14 days, a file could expire while the reviewer is away.

The step to take before setting any low number is to ask the Anthropic account team. Left alone, the value defaults to 2,555 days, about 7 years.